Priya maintains a code review helper that her company's engineers use in Claude. She has just rewritten one of its skills and wants her release script to publish the update to the existing entry.

The Claude Plugins API, available to Claude Enterprise organizations, has an endpoint for this called Create Plugin Version. It adds a version to a Plugin that the organization owns by accepting an upload of that version's files:

```
POST /v1/organizations/plugins/{plugin_id}/versions
```

The `plugin_id` path parameter is the ID of the Plugin being updated, and it always begins with `plugin_`. Priya puts her Plugin's ID in the path and sends the files as `multipart/form-data` with an Admin API key holding the `write:plugins` scope. Her Plugin must be in a `manual` marketplace for the upload to be accepted.